A reply from `claude-haiku-4-5` through the Anthropic Python SDK can end in two ways described in Claude Academy's API course. Claude may finish on its own after writing what it considers appropriate, or it may be stopped at a ceiling while it still has more to say, for example after 1000 tokens when the ceiling is 1000. Claude does not try to fill the allowance, since the ceiling works as a safety mechanism and not as a goal. The ceiling is set by the `max_tokens` parameter of `client.messages.create()`:

```python
max_tokens=1000
```